A new Workload Identity Federation rule on Claude Platform must say where it is enabled, and there are two ways to do so. To cover every workspace in the organization, set `applies_to_all_workspaces` to `true`. To pick a single workspace, which then supplies the quota, billing and rate limits for minted tokens, put its `wrkspc_...` ID in `workspace_id`. That choice is valid only for a workspace inside the same organization that counts the target service account among its members. Creation needs one of these two fields.